**Q: Two hooks, same tool call, different permission decisions. Which one wins?**

The most restrictive result applies. In the Claude Agent SDK, several hooks (your callback functions) can match one event, such as `PreToolUse` before a tool call, and each can return a `permissionDecision`. Suppose one hook returns `'allow'` to auto-approve a call while another returns `'deny'` for it. The denial is the more restrictive result, so the tool call is stopped.

Matching hooks run in parallel and can finish in any order, so the winner isn't the one that answers first or last. An auto-approval hook therefore doesn't override a blocking hook that matches the same call.